Running AI/ML processing on video, applying custom video effects, recording to a custom format and compositing video have one requirement in common: the code must get at individual frames. For an application built on the Zoom Video SDK, the Zoom plugin's Raw Video Capture example for Windows, found in Anthropic's knowledge-work-plugins repository, names these four cases as reasons to need frame-level access, and it says the feature to use for them is the Raw Data Pipe.